A tabletop role-playing companion saved a plot twist into the shared campaign notes that its narrator agent keeps. The developer wants to correct the note and also deal with the earlier version that still holds the spoiler.

Claude Managed Agents (beta) splits this across two resources inside a memory store. A memory is one individual entry, and memory versions are its history. In Python they are:

```
client.beta.memory_stores.memories          create / retrieve / update / list / delete
client.beta.memory_stores.memory_versions   list / retrieve / redact
```

She fixes the note with `memories.update`, finds the old version with `memory_versions.list`, and applies `memory_versions.redact` to it. Versions have neither delete nor archive, and memories have delete without archive. Go uses `client.Beta.MemoryStores.Memories` (`New`, `Get`, `Update`, `List`, `Delete`) and `client.Beta.MemoryStores.MemoryVersions` (`List`, `Get`, `Redact`). The SDK sets the memory store beta header, `agent-memory-2026-07-22`.